**`chat` and `sessions`: dividing messages and connector use**

`chat` and `sessions` are the objects inside `chat_cowork_unified_metrics`, which the List User Activity endpoint of the Claude Enterprise Analytics API returns. Under the session rule of November 20, 2026, the start of a session was the dividing line: messages counted in `chat` before it and in `sessions` after it. `message_count` could therefore be higher or lower in each object. In most chats, `connectors_used_count` and `distinct_connectors_used_count` split the same way, and each could be higher or lower when added across both objects.